Session metadata and agent metadata cannot choose a policy profile in the claude-quickstarts `openshell-policy/` demo, and that is deliberate. The choice belongs to the operator, who keeps a map from environments to profiles. When the dispatcher's hook logs `no profile for environment env_...; refusing`, the environment is absent from that map. Someone using a self-hosted environment they made themselves also has to put `ANTHROPIC_ENVIRONMENT_ID=env_...` in `.env`. Entries are added with this command:

```
agentpolicy environment set env_... <profile>
```